**Q: I thought `--verify` in the MCP Inspector CLI would fail on a skill that has no digests, but my job passed. Bug?**

That is the expected behavior. With `--verify` alone, a skill that advertises no digests is reported as unverifiable and the run exits `0`. To make missing digests fail the job, add `--require-digests`, which is used together with `--verify` and exits `9` for such a skill:

```bash
mcp-inspector --cli <server> --method skills/list --verify --require-digests
```

In that command, `<server>` stands for your stdio command, URL, or `--config`/`--server` flags. Exit code `9` is separate from `7`, which `--verify` uses for an SEP-2640 violation, so a CI job can tell the two failures apart.